Rosa's team keeps its coding conventions in a CLAUDE.md file in the repository, alongside skills and hooks. She is writing a script with the Claude Agent SDK and has started pasting those conventions into the prompt string, which goes stale whenever a teammate updates the file.

The setting-sources option loads them from the project. With the value `["project"]`, the SDK loads CLAUDE.md, skills and hooks from the current directory. The name is `setting_sources` in Python and `settingSources` in TypeScript:

```python
from claude_agent_sdk import ClaudeAgentOptions

options = ClaudeAgentOptions(setting_sources=["project"])
```

```typescript
const options = { settingSources: ["project"] };
```

CLAUDE.md is also a safer home for persistent rules than the initial prompt. Compaction, which replaces older messages with a summary, may not preserve early instructions, while CLAUDE.md content is re-injected on every request.